**Moving context editing thresholds from demo to production**

A 5,000-token threshold is useful for seeing context editing fire in a short demo, but a production agent on the Claude API should start clearing at 30-40k tokens. Result size matters as well. Memory tool results run to roughly 50-150 tokens each, whereas web search or code execution results are larger and call for a higher clearing amount, such as 3000-5000 tokens. Those two numbers are the `trigger` and `clear_at_least` fields of `clear_tool_uses_20250919`. This guidance appeared in the Claude Cookbook memory tutorial for Claude Sonnet 4.6, dated May 22, 2025, which described context management as beta.

```python
"trigger": {"type": "input_tokens", "value": 35000},
"clear_at_least": {"type": "input_tokens", "value": 5000},
```